Four backup models are listed in the config of a home-brewing advice bot, each with a different speed setting left by a different contributor. The new maintainer wants to know what each does when Claude declines a quick-reply request.

The bot uses server-side fallback, in which the Claude API retries a refused request on another model. Each backup is a fallback entry, and its `speed` has four possible states:

- Unset: fast where fast mode is available and has room, and standard otherwise. Fast applies only when the request sets `speed: "fast"`.
- `"standard"`: the attempt runs at standard speed.
- `"fast"`: fast only.
- `null`: it depends on the beta. `server-side-fallback-2026-07-01` gives standard speed, while `server-side-fallback-2026-06-01` treats the field as unset.

For the `null` entry, the maintainer has to check which of those two betas the bot sends.